Two conditions must be met before someone can choose how long Claude keeps an organization's conversations and projects. The organization has to be a Claude Enterprise plan customer, and the person making the change has to hold the Primary Owner role or the Owner role. Once both hold, that person can use the custom data retention controls to define retention periods for the organization.